After importing a batch of customer records from a spreadsheet, a pet-sitting marketplace finds that calls for two agencies fail with `400 invalid_request_error` and no error code. One imported identifier lost its last characters, and the other was copied from a sister company's system.

The marketplace has agencies pay for their own usage through linked billing, a beta on Claude Platform's Claude API. It names the customer in the `anthropic-user-profile-id` header, which must hold the ID of a user profile, the entry that represents that customer in the marketplace's organization. The API returns this 400 when the ID is malformed, like the truncated one, or when it isn't one of the requesting organization's user profiles, like the borrowed one.

In both cases, the developer looks up the agency's actual user profile ID and sends that in the header.